Timeliness is the first best practice listed in the reconciliation skill of Anthropic's finance plugin. It says reconciliations should be completed within the close calendar deadline. The skill gives the typical deadline as T+3 to T+5 business days after period end, which means three to five business days counted from the end of the period. That range is described as typical, and the close calendar deadline is the one to meet.